A startup's engineering manager signs her team in to Claude Code with API keys from a console organization. A developer heard that the `--channels` flag now supports that kind of login and asks whether the team can start using it. The organization also has managed settings in place.

Claude Code 2.1.128 made `--channels` work with console (API key) authentication, so the login method is supported from that release on. One condition applies to this team: console organizations with managed settings must turn the feature on explicitly. The required setting is:

```
channelsEnabled: true
```

Since her organization uses managed settings, updating Claude Code is not enough by itself. She has `channelsEnabled: true` set, confirms that the developer runs 2.1.128 or later, and tells him he can then use `--channels`.